A wedding-planning app needs a back-office job that adds, corrects and removes the individual notes its agent keeps about venues. The developer started listing separate create and delete permissions for the job's role and wondered how many it would take.

On Claude Platform on AWS, those notes are memories inside a memory store, and one AWS IAM action, `aws-external-anthropic:UpdateMemoryStore`, authorizes five routes:

```text
POST   /v1/memory_stores/{id}
POST   /v1/memory_stores/{id}/memories
POST   /v1/memory_stores/{id}/memories/{id}
DELETE /v1/memory_stores/{id}/memories/{id}
POST   /v1/memory_stores/{id}/memory_versions/{id}/redact
```

These cover updating the store, creating, updating and deleting a memory, and redacting a memory version. `CreateMemoryStore` and `DeleteMemoryStore` play no part in single-memory writes. The same mapping matters for deny rules: denying `aws-external-anthropic:Create*` still lets a principal create memories, and denying `Delete*` still lets it delete memories and redact versions.